An infrastructure engineer at a company making a code-review bot plans to refresh the cryptographic material behind its AWS KMS key. She has added a follow-up ticket to update Claude Console settings afterward, and she worries because attaching the key was permanent.

The ticket can be closed. Her key is a customer-managed key (CMEK): it stays in the company's key management service, and Anthropic uses it to encrypt the data of the Claude Platform workspace it's attached to. Enterprise Frontier Safeguards, which is in beta, is one way to get CMEK. Rotating key material inside the same key is supported and calls for no change in the Claude Console.

The permanence she read about concerns detaching the key or swapping in another one. A different key on Claude Platform requires a new workspace with that key, and moving traffic to it.